**Q: New to this. What is a subagent, and is it true Anthropic now considers them a bad idea?**

That isn't Anthropic's position. A subagent is an agent with its own context window, tools, and instructions, orchestrated by a coordinator. Anthropic's October 22, 2026 article "Building agents: When to fold subagents into your main agent loop" argues for using fewer of them in many deployments, but it still calls subagents "a core component of agent design." It names three things they are effective at: verification, parallel work, and modular permissioning. Anthropic also says it uses subagents in many of the agents it builds on Claude Platform, and gives its multi-agent research system as an example.